**When even the train score falls**

Sometimes an edit to a Claude-powered app brings no gain on the eval's test cases and also scores worse on the train split, the cases whose failures were read during iteration. Piling another edit onto it is the wrong move in `/claude-api hillclimb`, where knowing which change produced which effect is part of the discipline. The next round should start without the failed edit, so the required action is a revert of the regressed round.